A security operations analyst at a hotel chain can't see the current state of every laptop and server, and his team spends its days on multi-step manual work. His manager asks him to find Claude-powered tools worth evaluating.

Claude Marketplace's "Agents and products" page lists three relevant partner products, each described by its own listing. Tanium Cloud's listing offers "Real-time visibility and control across every endpoint." Tenable Hexa AI's listing says it automates complex security workflows and transforms exposure intelligence into continuous action. CrowdStrike Charlotte AI's listing reads, "Accelerate outcomes with autonomous intelligence fueled by world-class expertise." The first matches his visibility problem and the second his manual workload. If the chain has an Anthropic commitment and is eligible, it can put a portion toward eligible products; this way of buying is in limited preview, and selecting "Request to buy" checks eligibility.